Which URL should a test-generation plugin call to watch a long test file take shape? Its author has Claude emit the file through a `write_tests` tool and is hunting for a special live-output address, partly so that the plugin's help page can name the endpoint and its data terms.

The answer is a flag on an ordinary Messages API call. Fine-grained tool streaming is switched on by setting `eager_input_streaming` to `true` on the tool in a streaming request, and the fragments arrive through the same streaming events as standard tool use, as `input_json_delta` events carrying `partial_json` strings. They are not validated, so the joined string might not parse.

The help page needs only one path. `/v1/messages` is the sole endpoint listed under the feature's data handling terms. Those terms are HIPAA Eligible, and zero data retention Eligible with restrictions for Covered Models.